A finance controller is budgeting a project to pull order and inventory data out of the company's main business system, and she assumes that access will be free because the software is already paid for. The known-systems reference in the Claude for Manufacturing plugin gives her a reason to check.

That reference, part of the `custom-connector` skill, lists the ERP (enterprise resource planning) systems that plants run: SAP S/4HANA and ECC, Infor M3, Infor CloudSuite/LN, Epicor Kinetic, Plex, Global Shop, JobBoss and E2. It says most of them have REST or OData APIs, and that SAP exposes OData services and the BTP layer. It also warns that API access is sometimes a separately priced license tier. Before she fixes the budget, the controller should confirm whether her company's license includes the API.